**`create_sdk_mcp_server` (Claude Agent SDK for Python)**

`create_sdk_mcp_server` bundles custom tools, meaning async functions decorated with `@tool`, into an MCP server. It is imported from `claude_agent_sdk` and takes a `name`, a `version` and a `tools` list. The resulting server reaches the agent through the `mcp_servers` dict of `ClaudeAgentOptions`, the object that holds an agent's configuration in the Claude Agent SDK for Python.

```python
from claude_agent_sdk import create_sdk_mcp_server, ClaudeAgentOptions

my_server = create_sdk_mcp_server(
    name="myserver",
    version="1.0.0",
    tools=[my_tool, another_tool],
)

options = ClaudeAgentOptions(mcp_servers={"myserver": my_server})
```